**Listener loading with `await import(filePath)`**

`await import(filePath)` is how the Claude Agent SDK email-agent demo (TypeScript) loads a listener file, a script that must export both `config` and `handler`. A module lacking either export is logged as invalid and skipped. When the import itself throws, the error is logged and the other listeners continue loading.

```typescript
try {
  const module = await import(filePath);
  if (!module.config || !module.handler) {
    console.error(`Invalid listener ${filename}: missing config or handler`);
    return;
  }
  // Load listener...
} catch (error) {
  console.error(`Failed to load ${filename}:`, error);
  // Continue loading other listeners
}
```